**Rate limit reports by organization and by workspace on Claude Platform**

*Our capacity planning happens per team, and each team has its own Claude workspace. Is rate limit reporting only available for the whole organization?*

It is available at both levels. The Claude Platform Rate Limits API provides rate limit report endpoints for the organization and for its workspaces, and the endpoints come with filters. For per-team planning, use the workspace reports, and use the organization report when you need the organization-level view. The endpoints and filters are documented at `https://platform.claude.com/docs/en/manage-claude/rate-limits-api.md`. A separate page, `https://platform.claude.com/docs/en/api/rate-limits.md`, lists the current rate limits by tier and model.